**Announcing examples explicitly in a Claude prompt**

Sample input/output pairs should not appear in a prompt for Claude without a statement of what they are. One of the best practices for one-shot and multi-shot prompting (prompting with one example or with several) is to be explicit about what is being shown. A short introductory line does this by saying that an example input and its ideal response follow. A suitable wording is "Here is an example input with an ideal response".